# Worked Example: Why the First Agent Session Produced Zero Code

This example follows a failure recorded in LEARNINGS.md of anthropics/riv2025-long-horizon-coding-agent-demo, the archived re:Invent 2025 demo that runs a coding agent on AWS Bedrock AgentCore.

**Compare the policy with the model.** The CDK-generated `AgentCoreBedrockInvokePolicy` allowed this resource, with `<REGION>` as the target region:

```
arn:aws:bedrock:<REGION>::foundation-model/anthropic.*
```

The demo's default model was `us.anthropic.claude-opus-4-6-v1`, a cross-region inference profile. Its ARN prefix is `us.anthropic.*`. The wildcard `anthropic.*` does not match that prefix, so `InvokeModel` calls failed silently with access denied. The document calls this the primary cause of the empty first session.

**Explain the missing error message.** `AgentCoreCloudWatchPolicy` permitted only `cloudwatch:PutMetricData`. With no `logs:*` permissions, the OTEL exporter silently failed to create its log group or write events, so container errors could not be seen and all later debugging became much harder.

**Restore visibility.** An inline policy on the AgentCore execution role allows `logs:CreateLogGroup`, `logs:CreateLogStream`, `logs:PutLogEvents`, `logs:DescribeLogGroups` and `logs:DescribeLogStreams` on `arn:aws:logs:<REGION>:<ACCOUNT_ID>:log-group:/aws/bedrock-agentcore/*:*`.

**Restore model access.** A second inline policy allows `bedrock:InvokeModel` and `bedrock:InvokeModelWithResponseStream` on four resources:

```
arn:aws:bedrock:*::foundation-model/us.anthropic.*
arn:aws:bedrock:*::foundation-model/anthropic.*
arn:aws:bedrock:*:<ACCOUNT_ID>:inference-profile/*
arn:aws:bedrock:*::foundation-model/*
```

**Note what remains.** Both problems are marked as needing a root fix in the CDK code. The resource in `infrastructure/lib/claude-code-stack.ts` should use `us.anthropic.*` or a wildcard covering both prefixes, and `AgentCoreCloudWatchPolicy` should gain `logs:*`.